**Contents of a brand guidelines document for Claude**

A brand guidelines document gives Claude the details it needs to keep designs visually consistent. It can cover four areas. Typography choices are the fonts, sizes and weights. The color palette lists hex codes and says when to use each color. Spacing rules set margins, padding and hierarchy. Aesthetic direction describes mood, style and design principles.